Hamid's online cooking school has a "Get Support Help" button that does nothing yet. He wants a student's click to open a shared view with staff, tied to that student's support case.

In the Zoom plugin's customer support co-browsing guide (GitHub repository anthropics/knowledge-work-plugins), the click handler asks the developer's own server for a token and then starts the Zoom Cobrowse SDK session with it:

```javascript
document.getElementById("start-cobrowse").addEventListener("click", async () => {
  const caseId = getCurrentCaseId();

  const response = await fetch("/cobrowse-token", {
    method: "POST",
    headers: { "Content-Type": "application/json" },
    body: JSON.stringify({
      role: 1,
      userId: "customer_" + Date.now(),
      userName: "Customer",
      caseId: caseId
    })
  });

  const { token } = await response.json();
  sessionRef.start({ sdkToken: token });
});
```

The POST to `/cobrowse-token` sends `role: 1`, which marks a customer, along with the case ID. The variable `sessionRef` holds the session saved earlier from `ZoomCobrowseSDK.init`, and the returned token goes into `start` as `sdkToken`.